Midway through an upgrade, the engineer running a bike-share repair agent wants the outbound proxy's log to show which server version sent each model request. He also asks what else that marker reveals.

Self-hosted Claude Managed Agents provides it in the `User-Agent` header. Every model call and every request to list models has one, and it names the server software and its version.

The header itself doesn't identify the deployment. On calls to the Claude API, the organization is still known, because the server's credential identifies it. Where the header reaches Anthropic, such as on calls to the Claude API and to Microsoft Foundry, Anthropic can use it to count usage of self-hosted Managed Agents.